# Design note: labels and icons for an MCP prompt picker

**Context.** Our client lists prompts from servers that follow Model Context Protocol (MCP) version 2026-07-28. The reference fixture for the picker is this `prompts/list` response:

```json
{"jsonrpc": "2.0", "id": "list-prompts-example", "result": {
  "resultType": "complete",
  "prompts": [{
    "name": "code_review",
    "title": "Request Code Review",
    "description": "Asks the LLM to analyze code quality and suggest improvements",
    "arguments": [{"name": "code", "description": "The code to review", "required": true}],
    "icons": [{"src": "https://example.com/review-icon.svg", "mimeType": "image/svg+xml", "sizes": ["any"]}]
  }],
  "nextCursor": "next-page-cursor",
  "ttlMs": 600000,
  "cacheScope": "public"
}}
```

**Labels.** The picker shows "Request Code Review" for this entry and keeps `code_review` for program logic. MCP assigns those roles: the optional `title` is the human-readable text for end users, while `name` is intended for programmatic or logical use. Had the server omitted `title`, the row would read `code_review`, since `name` is the display fallback.

**No shared label helper with tools.** We considered one function for both prompts and tools and rejected it. `Tool` is an exception to the fallback rule: when a tool lacks `title`, its `annotations.title`, if present, should take precedence over `name`.

**Icons.** A prompt's `icons` field is optional and holds sized icons for display in a user interface. Because the picker renders icons, PNG (`image/png`) and JPEG (`image/jpeg`, also `image/jpg`) are formats that it MUST support. WebP (`image/webp`) and SVG (`image/svg+xml`) sit at the SHOULD level. The fixture's only icon is an SVG, a format that scales but requires security precautions, so SVG support ships together with those precautions.